Interactive connectors are a Claude feature that Anthropic announced on January 26, 2026. They are powered by MCP Apps, an extension to the Model Context Protocol, and they let a person open a work tool and interact with it inside a Claude conversation. The announcement's examples were building and updating project timelines in Asana, drafting, editing and sending Slack messages in a formatted preview, and visualizing ideas as diagrams in Figma, all without switching tabs.